**Q: What do we have to add to our admin panel so customers can use Claude's auto-connect with our connector? Is one issuer field enough?**

Auto-connect is Claude's name for Enterprise Managed Auth, available on Team and Enterprise plans. Give these settings to each workspace's administrators and nobody else:

- **On or off**: a control that enables or disables Enterprise Managed Auth for the workspace.
- **Trusted issuer URLs**: a field to set and remove the issuers of identity assertions that the workspace trusts. Require `https`, and allow Claude issuer URLs.
- **Tenant ID**: your ID for the workspace, if you use one, shown so they can copy it.

Allowing more than one issuer helps customers who run several Claude organizations, since every Claude organization has its own issuer.